# Questions about matching names and IDs in the Claude Enterprise Analytics API

**Why does one project seem to be listed twice?**
It was probably upgraded. Upgrading a classic project (a bundle of chats) to the new projects experience (one continuing conversation where Claude coordinates work and starts a thread per task) archives the original and creates another project with its own `chan_` ID. The chats remain in the classic project. Both IDs can then be reported, one per endpoint, with no field connecting them.

**Can rows from the two project endpoints collide on ID?**
No. `/v1/organizations/analytics/apps/chat/projects` covers classic projects and `/v1/organizations/analytics/projects` covers the new experience, and no ID is shared. Full coverage takes a call to each. Classic numbers can shrink as people move, because they exclude new-experience usage.

**Do the rows have identical columns?**
They differ. On `/v1/organizations/analytics/projects`, IDs begin with `chan_` where classic ones begin with `claude_proj_`, and `distinct_session_count` takes the place of `distinct_conversation_count`. Query parameters match the classic endpoint, with the `project_id` filter limited to `chan_` IDs.

**Could `project_name` serve as a join key?**
It is unreliable for that. On the new endpoint the name is `null` if the project is private, deleted, or has no name. `project_status` helps identify deletion: it reads `active` or `archived`, and `null` for a deleted project.

**Does `null` mean zero elsewhere?**
No. Inside per-product metric objects, a `null` field means the value is not available. One case is `distinct_skills_used_count` in `chat_metrics`, which is `null` under a project filter on user activity.

**Why is the `mcp-atlassian` connector missing from connector usage?**
It is there under a normalized name. The endpoint merges variants from different sources, so `mcp-atlassian`, `atlassian_MCP`, and `Atlassian MCP server` each appear as `atlassian`.